**I have the ID of one of our external key configs. How do I look up just that one through the Claude API?**

Call the Get External Key endpoint, `GET /v1/organizations/external_keys/{external_key_id}`. It retrieves a single external key config by its ID, and the lookup covers configs in the caller's own organization. An external key config is the Claude API's record of a CMEK key setup, returned as an `ExternalKey` object. Put the ID into the path in place of `{external_key_id}`. With an ID like `ekey_01SDCCSbTxrXDpWc1phhtcfK`, the request line becomes:

```
GET /v1/organizations/external_keys/ekey_01SDCCSbTxrXDpWc1phhtcfK
```

The ID is the endpoint's only path parameter, so one request fetches one config.